**Worked example: Zoom Virtual Agent chat in an Android app**

A developer tells Claude that her Android app should show Zoom Virtual Agent web chat in a WebView, with a native bridge for closing the chat and handing it off. She has installed the partner-built Zoom plugin from anthropics/knowledge-work-plugins, whose `build-zoom-virtual-agent` skill covers this kind of work.

The request matches one of the skill's five high-level scenarios: mobile app WebView chat with a native close/handoff bridge. The other four are a website campaign launcher with contextual customer attributes, external URL handling under a system browser versus in-app browser policy, knowledge-base sync from external systems using a custom API connector, and a cross-team support flow that escalates from bot to live support with a handoff payload.

Routing comes next. The skill has web, android and ios platform sub-skills, and it directs requests for native mobile wrappers around web chat to the Android or iOS one, so Claude uses `android/SKILL.md`. Had she asked only for a website bot embed and campaign controls, the skill would have kept Claude on `web/SKILL.md`.

Two instructions from the skill's lifecycle then shape the build. After the SDK is initialized in the WebView, the app calls no APIs until the SDK is ready, which it can wait for with either `waitForReady()` or the `zoomCampaignSdk:ready` event. Her design also needs native orchestration, which is the condition under which the skill says to register the bridge handlers `exitHandler`, `commonHandler` and `support_handoff`.